Replay Theater, a Claude Code mod that replays the last turn's file edits, can be opened in two ways after a turn ends. One is to type its slash command and press Enter:

```text
/replay
```

The other starts with `ctrl+x` and then `Tab`, which focuses the band above the prompt. With the band focused, pressing `r`, or Enter on the Replay button, opens the replay.